Insuring a shipment, working with a claim and creating a refund from Claude are covered by eight named tools. Five carry the word claim: `claims`, `create_claim`, `cancel_claim`, `create_claim_message` and `list_claim_messages`. Two concern insurance, `insure_shipment` and `insurances`, and one concerns refunds, `create_refund`. They belong to EasyPost, a plugin in the Claude marketplace for managing shipping through a connected EasyPost account.